The no-gap Docker Compose change for a Claude Enterprise MCP tunnel runs two Compose projects from one deployment directory, so both use the same files. This matters when a check on the new proxy, the new tunnel client or the tool-call test fails. Besides removing the new project, undo or correct the edit immediately. The first project reads those same files when it restarts, and an uncorrected edit would then reach it too.